**Q: Need the model IDs that accept tool definitions on Claude Platform for an allowlist. Is it just Opus and Sonnet?**

Five families support defining tools:

- **Opus:** `claude-opus-5-6`, `claude-opus-5-5`, `claude-opus-5`, `claude-opus-4-8`, `claude-opus-4-7`, `claude-opus-4-6`, `claude-opus-4-5-20251101`
- **Sonnet:** `claude-sonnet-5-6`, `claude-sonnet-5-5`, `claude-sonnet-5`, `claude-sonnet-4-6`
- **Haiku:** `claude-haiku-5-5`, `claude-haiku-4-5-20251001`
- **Fable:** `claude-fable-5-2`, `claude-fable-5-1`, `claude-fable-5`
- **Mythos:** `claude-mythos-5-2`, `claude-mythos-5-1`, `claude-mythos-5`, `claude-mythos-preview`

That makes 20 IDs, so an allowlist limited to Opus and Sonnet would miss the nine Haiku, Fable and Mythos models. Two IDs carry a date suffix, `claude-opus-4-5-20251101` and `claude-haiku-4-5-20251001`, so copy those in full when you build the list.